**How do I compare the ways of building an agent with Claude?**

*I keep seeing different product names and can't tell what separates them. My lead wants a one-paragraph summary.*

There are three paths, and they differ in how much control you keep and how much of the implementation you offload to Anthropic.

- **Messages API:** the most control. You write the agent loop and run your own tools and infrastructure.
- **Claude Agent SDK:** in between. It provides the agent loop and tool execution in a process you operate.
- **Claude Managed Agents:** the most offloading. Anthropic hosts the agent loop, tool execution, and runtime.

For your lead's summary, frame the choice as one question: which of those parts does your team want to write and run, and which should go to Anthropic?